Claude Motion gives better results when the prompt covers three things: who will watch the animation, where it will play, and roughly how long it should run. Attachments help too. Adding the report, data, or images Claude should use means the animation is built from the user's own content. Claude Motion is in beta on Team and Enterprise plans.